**I always start sessions in a worktree out of habit. Any reason not to when I plan to disconnect from my SSH host?**

There is one. If a Claude Desktop SSH session will keep running on the remote machine after you close your laptop, go offline, or quit Desktop, start it without a worktree. Edits in a worktree can fail while Desktop is disconnected, which can delay or end the task while you're away. Make the choice when you start the session: for an unattended run with Desktop disconnected, skip the worktree and let Claude Code work in the folder that you selected on the remote machine.